A lawyer whose firm operates outside the United States does not want an AI usage policy built on American templates. The policy-starter skill of the ai-governance-legal plugin, in Anthropic's claude-for-legal repository, addresses this directly. It tells Claude to run web searches for the most recent published model AI policies and guidance before drafting, and to derive the sources from `## Regulatory footprint` in the practice profile, the file describing the team at `~/.claude/plugins/config/claude-for-legal/ai-governance-legal/CLAUDE.md`. US sources are not to be hardcoded for a global user.

If the footprint is empty or reads `[PLACEHOLDER]`, Claude is to ask: "What jurisdiction(s) does your organization operate in? I'll draft from the model policies that match your regulatory environment and professional responsibility framework, not a US-centric template."